**The breakpoint stayed put, but the content before it changed**

In these two messages, the thinking block sits upstream of the prompt cache breakpoint:

```text
Assistant: [thinking 1] [tool_use]
User:      [tool_result, cache breakpoint]
```

Once the user later sends ordinary text, `thinking 1` is removed and cached messages miss from its position, so marking the tool's output gave no protection. The reason is stripping of earlier thinking, which on the Claude API is the default for Claude Haiku 4.5. Claude Opus 4.1, Claude Opus 4, Claude Sonnet 4.5 and Claude Sonnet 4 also strip by default, on those platforms where they are still served.